**Prompting for schema compliance feels fragile. Is there a real feature?**

*My system prompt begs Claude to respect the argument format of my tools. I assumed prompt wording was the only lever that the Claude API offers.*

A dedicated feature exists, and it is called strict tool use. You turn it on by setting `strict: true` on your tool definitions, and its purpose is to have tool inputs follow your schema.

The inputs in question are the `input` object of each `tool_use` block, which your code passes to the tool, and the schema is the tool's `input_schema`. The setting belongs on the tool definitions, so that is where the change goes. Strict tool use concerns what Claude sends to a tool. A tool that throws while running still gets reported with a `tool_result` that has `"is_error": true`.